**Do I have to write out those long constants for `model` and `service_tier` in the Anthropic Ruby SDK, or is a symbol fine?**

Either is accepted. Enum parameters have what the SDK calls a "relaxed" type, meaning they take an enum constant or its literal value. The difference is that constants preserve the tagged type information, which is the Sorbet type linking the symbol to its enum.

```ruby
anthropic = Anthropic::Client.new

# Constants
anthropic.messages.create(
  max_tokens: 1024,
  messages: [{role: "user", content: "Hello, Claude"}],
  model: Anthropic::Model::CLAUDE_OPUS_5_6,
  service_tier: Anthropic::MessageCreateParams::ServiceTier::AUTO
)

# Literals
anthropic.messages.create(
  max_tokens: 1024,
  messages: [{role: "user", content: "Hello, Claude"}],
  model: :"claude-opus-5-6",
  service_tier: :auto
)
```